`skill_id` and `display_name`, two skill fields in Claude Managed Agents (beta), change spelling between Claude SDKs. `skill_id`, the identifier of an attached skill, is `skillId` in Java, `skillID` in PHP, and `SkillID` in C# and Go. `display_name`, the optional label set when a custom skill is created, is `displayName` in Java and PHP and `DisplayName` in C# and Go. The C# and Go SDKs also write `skills`, `type`, and `version` as `Skills`, `Type`, and `Version`.